**Q: If my access controls are airtight, a hijacked agent can't hurt anything else. Why bother with isolation?**

That premise is mistaken. Anthropic's guide "Zero Trust for AI agents" notes that even with perfect access controls, a compromised agent can exploit the permissions it was granted to attack adjacent systems. The guide therefore treats resource boundaries as a capability of their own. Resource boundaries are isolation mechanisms, and their job is to contain the blast radius of a compromise. They do this in two ways: by preventing lateral movement between agents and by limiting what a compromised agent can reach.